**Task budgets**

Task budgets are a Claude Platform feature that hands Claude a token budget spanning the full agentic loop. The budget is advisory: its role is to help the model self-regulate while working through long agentic tasks. This is a separate feature from the `effort` parameter, which controls how many tokens Claude spends when responding to requests.